An e-commerce copywriting tool needs to switch a retailer's charges from its old Claude organization to a new one. The developer considers creating a second customer record, but Linked billing (Claude Platform OAuth, in beta) moves the customer with the user profile they already have.

1. Unlink the customer. Skip this if they have already unlinked your app on their Linked platforms page.
2. Send them to approve again with the same user profile and the same scope. Have a person with the Admin or Billing role in the new organization approve for it.
3. Replace the earlier `connection_id`, the ID of the record tying their organization to the profile, with the new one. If you use the customer's OAuth tokens, store the new tokens too.

Afterward the profile reads **Linked** again, this time through the new organization.